**Q: My books are in Xero, not QuickBooks. I assume the month-end close in Anthropic's Small Business plugin is a completely different process for me?**

Mostly it is the same process. The month-end-prep skill in the Small Business plugin (GitHub repository anthropics/knowledge-work-plugins) carries a Xero reconciliation reference, `xero-reconcile.md`, described as a sibling of `quickbooks-reconcile.md`. Both ledgers go through the same close sequence and end with the same close packet. Two things change for Xero: the reads, meaning which data is pulled from the ledger, and the "needs attention" signal, meaning what gets flagged for the owner to deal with. Those differ because Xero's data model differs from that of QuickBooks.